A travel company connects a messaging app to a trip-planning agent. Customers type in bursts: a destination, then dates, then a correction. The developer built a local holding buffer that releases each message only after the agent answers the previous one, and it makes the bridge more complicated.

Claude Managed Agents already does this ordering. User events sent to a session through `POST /v1/sessions/{id}/events` are queued on the server and processed in order, so the client does not have to wait for a response before sending the next one. A chat bridge can forward each rapid follow-up as a `user.message` event when it arrives.

Two states are exceptions. When a call is waiting on the client (`stop_reason: requires_action`) or the session is paused at its budget (`budget_reached`), a `user.message` returns a 400. With async tools, a session waiting on the client usually accepts it.